Civitatis, a Claude marketplace plugin for tours and activities, can produce a day-by-day itinerary for a multi-day trip when the user asks for one. It builds the plan automatically from the destination's top activities. Alternatively, it lets the user customize the itinerary with specific tours that they have already found.